The speed-to-lead skill in Anthropic's Small Business plugin applies two rules on length and scheduling to all lead replies. "Under 100 words" holds because prospects are contacting competitors in the same sitting. "Real times only" means reading the calendar before proposing a meeting, since an offered slot that turns out to be taken costs a second exchange at the exact moment speed mattered.